For payment webhooks, a developer at a language-school booking site always starts ngrok and pastes the temporary address. He plans the same shortcut for the service that will approve or reject staff prompts to Claude.

The shortcut won't work with Inference hooks, the Claude Enterprise feature that asks an organization's AI security server for an allow or deny verdict before Claude processes an item. Anthropic's network policy blocks reverse-tunnel hosts, including ngrok and similar services, so even testing can't go through a tunnel. He should deploy the server on a domain the company controls. The endpoint must be an `https://` URL on port 443, on a publicly routable host. It has to answer directly, because redirects aren't followed and count as failures. Verdicts must come back as HTTP 200.